**Dropped events on a busy repository**

A burst of repository activity can leave some matching events without a session from a Claude Code cloud scheduled task that has a GitHub trigger. Once a limit is reached, further events are dropped, and this continues until the hourly window resets. One limit applies to the individual task and another to the whole account. These are the per-task and per-account hourly caps on GitHub webhook events in the research preview feature.